A security engineer at a logistics company is wiring Claude Enterprise events into an alerting pipeline. She needs to know two things before choosing a polling interval and a storage plan: how quickly a new event shows up, and how long old ones stay available.

The Activity Feed of Anthropic's Compliance API, the organization's record of who did what and when, answers both. A new event becomes queryable within 1 minute of occurring, so her poller should expect a login or a file upload to appear inside that window and should not treat a gap of a few seconds as a failure. The feed retains 6 years of organization activity, so an investigation can look years back, within the period that was recorded. If her dashboards need history older than 6 years, the Activity Feed will not hold it.